A developer recovering from a wrist injury prefers to speak her prompts to Claude in VS Code. On the office network, which runs a proxy that inspects TLS traffic, each attempt ends with `Dictation error: Couldn’t connect to the speech service`. A teammate on an earlier version sees `Dictation error: WebSocket error:` instead.

Those messages come from voice dictation in the Claude Code VS Code extension, and they can appear when Claude Code doesn't yet trust the proxy's certificate. She can confirm that before asking IT for anything:

1. Run **Claude Code: Show Logs** from the Command Palette.
2. Find the newest `WebSocket error` line.
3. Check it for a certificate error such as `unable to get local issuer certificate`.

Such an error confirms the cause. The fix is to point `NODE_EXTRA_CA_CERTS` at the proxy's root CA certificate, using extension version 2.1.307 or later.